**Claude Code CLI flags and their Code tab controls**

Several Claude Code CLI options map to controls in the Code tab of Claude Desktop:

- `--model` and the `ANTHROPIC_MODEL` environment variable correspond to the model picker in the row under the prompt box, which can also change the model mid-session.
- `--permission-mode` corresponds to the mode selector.
- `--verbose` corresponds to Verbose view mode.
- `--resume` and `--continue` correspond to clicking a session in the sidebar, or typing `/resume` in the prompt box to pick up a session started from the CLI.